**Q: Can I try app tools using the MCP Apps example servers in Claude Desktop?**

No. Claude Desktop runs those examples as local servers, while app tools need a connector backed by a remote server. The same goes for entry points and embedded websites.

To test any of the three, use your own MCP server and add it to Claude as a custom connector. If the server runs on your machine, expose it through a tunnel before adding it.

Organization access matters too: app tools (tools in the app's UI that let Claude change what it shows), entry points, and embedded websites in custom connectors aren't available in every organization. The examples remain useful for seeing how an MCP App, interactive UI rendered in a conversation, looks and behaves.